**I'm new to programmatic buying. I assume the Automations.app DV360 plugin can help me lay out a campaign before anything goes live, down to the line items. Is that true?**

That's true. The Display & Video 360 Skills - Automations.app plugin, listed in the Claude marketplace, includes a skill named `dv360-campaign-planning`. Per the listing, it plans at three levels in Google Display & Video 360 (DV360): campaigns, insertion orders and line items. It organizes that plan around four inputs, which are the objective, the inventory, the audience and conversion measurement. Programmatic campaign planning is also the first area named in the plugin's overall description of its 12 AI agent skills.